**Can a self-hosted session put its memories in a custom folder?**

No option exists for placing a memory store in a directory of your choosing, such as one inside the session's working directory. In Claude Managed Agents with a `self_hosted` environment, the store's name decides the location. A store titled "User Preferences" is downloaded by the SDK worker (`EnvironmentWorker`, Python, TypeScript or Go) to `/mnt/memory/user-preferences/`, which is also where a cloud session would find it. The agent is told the location through the session's system prompt. This name-derived directory under `/mnt/memory/` is called the store's mount path.